**Our content lead must sign off on every wording change. Can we still hill-climb?**

*The prompt behind our Claude app produces onboarding emails that customers read. I figured an automated eval loop was ruled out.*

You can still use it. In the `/claude-api hillclimb` loop, which repeatedly changes the app and reruns a fixed eval, the default is that each round's change is applied and you review the result afterward. The alternative shows you each round's diff for a yes or no before it runs. That mode is recommended for customer-facing copy like yours, for legal, medical or regulated content, and for anything a human must own. The choice is made during plan approval and recorded as `approve_each_round` in `_state.json`, the loop's state file, where the default looks like this:

```json
"approve_each_round": false
```